**Q: New to this. I clicked "Connect a Google Cloud identity" for Claude Tag and got a card full of values. Which ones do I copy, and do I finish the dialog now?**

In **Cloud roles** on the **Federated agent access** page, the card titled **Set the workload identity provider to accept these values** has what you need. Copy the **Issuer** and **Subject prefix** rows, then click **Cancel**. You connect the identity only after Google Cloud is set up.

Skip the **JWKS URL** row, because Google reads the keys from the issuer. The card has two more rows: **Tenant ID for tokens** shows your organization ID, and **Attribute condition** holds the prefix form of the condition, the one that admits every agent in your organization to your workload identity pool.